**Troubleshooting: Claude add-ins for Microsoft 365**

**Chat history or uploaded skills are missing on Windows.** After the September and October 2026 Microsoft 365 updates on Windows, some users were missing their chat history and uploaded skills in the Claude add-in. Anthropic was working with Microsoft to solve the issue.

**Dictation is not available.** Check how the user signs in and where inference goes. Dictation works only with Claude account sign-in and inference at `api.anthropic.com`, so a deployment through Amazon Bedrock, Vertex AI, Microsoft Foundry, or an LLM gateway does not offer it. Where the feature is available, the add-in sends the user's Claude access token and streams audio over a WebSocket connection to `pivot.claude.ai`. That host forwards both to Anthropic's transcription service and returns the transcribed text.

**Claude for Outlook is not working on a third-party connection path.** A connection path is the route, chosen by the IT admin, that the add-in uses to reach the provider. Outlook adds two requirements on every such path:

- Microsoft Graph admin consent for `Mail.ReadWrite`, `Calendars.Read`, `User.Read`, and `offline_access`, granted via Anthropic's app or the organization's own Entra app registration.
- Claude Opus 4.7 or later, or Claude Sonnet 5 or later, available on the path.

**A Foundry direct setup is not working.** On this path the add-in calls the organization's Microsoft Foundry resource directly. Verify that the resource has at least one Claude model deployed, then inspect the deployment name. It must be the default model ID, such as `claude-opus-4-8`, and a custom label like `finance-assistant` does not qualify.